"Direct and factual, written for a manager to skim" tells Claude two things: the audience and the way the text should read. That is setting the tone. A phrase like "Three sections, wins, blockers, and priorities, each with at most three bullets" does another job, handing Claude an exact shape to fill, and that is naming the format. Both belong in the description a user gives when asking Claude to create a Claude Skill.